**Where a note like `contact-2.md` comes from**

A memory note with a numbered name such as `contact-2.md` in a Claude Desktop on third-party (3P) project can be the result of a file-name clash during a merge. If an imported duplicate project and your existing project each have a note with the same file name, yours stays in place, and from version 20.12914.0 the duplicate's note arrives renamed. Copied notes take effect immediately in new tasks and scheduled tasks, although a nearly full disk or a version older than 6.6395.0 prevents the copy. The action responsible is **Merge into existing**.